"Who do I ask if I want this kept longer?" That ticket reaches a construction company's help desk often enough that a developer is adding a routing rule for Claude data. The answer depends on which kind of Compliance API data the ticket is about.

- **Activity Feed records:** Anthropic controls them, and they are retained for 6 years.
- **Local session transcripts** (sessions on users' machines): Anthropic controls them by default, and the organization does when it sets a custom period.
- **Chat, file and project content:** the organization controls it through its claude.ai retention policy, although a user can delete it sooner.
- **Claude Tag session transcripts:** the organization controls them.
- **Other remote session transcripts** (sessions in the cloud): users control them by default. The organization's retention policy also covers sessions that Claude starts from a chat.

The routing rule therefore keys on data type first.